**Status 413 versus 400 for Files API size limits**

A 413 from the Files API is the "file too large" error, and it means a single file exceeds the 500 MB limit. The organization-wide limit uses a different status: once your organization has reached 1 TB of storage, the Files API returns a 400 "storage limit exceeded" error. The first concerns the size of one file, and the second concerns the total that the organization has stored.